**We've had Inference hooks live for a week and I only ever see `"type": "prompt"`. People definitely use tools and upload files. Did I misparse something?**

Check your organization's settings before you blame the parser. Two of the three Inference hooks frames (the request bodies that Anthropic sends to your AI security server) are switched on per organization. Tool call frames, with `type` `"tool_call"`, go out only when **Validate tool calls** is on. File frames, with `type` `"file"`, go out only when **Check files** is on, and only for files that a file check covers.

A Claude Enterprise organization can receive some kinds of frame and not others, so write the server without assuming that all three will arrive.